**Does a record at `/v1/user_profiles` accumulate that customer's chat history? And is there anything I'm not allowed to put in it?**

A profile holds no chat history. In the Claude API, user profiles are metadata about your end customers, and they don't contain prompts or outputs.

One thing must stay out: protected health information (PHI). HIPAA-enabled organizations can use user profiles, but the user profiles API is not a HIPAA-eligible service, so PHI must not be included in the profile data you send.

Profiles are also not eligible for zero data retention, whether Legacy ZDR or Enterprise Frontier Safeguards (EFS ZDR, in beta). The profile data you send is retained according to standard policy until you delete the profile.